Which key gets modified by a call to Update API Key, a beta endpoint of the Claude API, is decided by the URL and not by the JSON body. The caller puts the key's ID, a string such as `apikey_01BcDeFgHjKmNpQrStUvWxYz`, in the last segment of the path `/v1/organizations/api_keys/{api_key_id}` and sends a `POST`. That last segment is the path parameter called `api_key_id`.